Proper integration of Claude ticket routing means deciding how the Claude-based routing script fits into the architecture of your greater ticket routing system. One such decision is how tickets reach the script: through webhook events sent by the support ticket system (push-based) or through scheduled retrieval by your code (pull-based). That choice depends on the APIs your ticketing system provides, and the script needs a service wrapper either way.